**Settings → General → Instructions for Claude** is where an advisor can save a book-of-record choice (which system to trust for a household) under the estate-and-tax-brief skill of Anthropic's Claude for Financial Advisors plugin. Once the advisor names the system, and before the first read of it, Claude offers this text to paste: "For the [household] household, treat [system] as the book of record for [data type]. Don't ask me to choose again for this household." The skill says Claude can't write those settings, so it must never offer to save the choice itself or say it has.